**A shift planner that reasons while older talk is condensed**

A restaurant rota tool returns Claude's thinking blocks with each request, on a model with preserved thinking. Managers keep adding constraints while the app has earlier messages summarized in parallel. The developer asks what status those late additions have.

This is background compaction, a Messages API beta on select models (header `compact-2026-09-04`). Turns appended while the summary is being written are called kept turns: the returned block replaces only the messages that were sent for summarizing, and the newer ones remain after it. Their thinking is not valid unconditionally. It stays valid only while the conditions for kept thinking hold. During the wait, the app should append turns without editing existing history. It should then send the swapped history on the first request after the block arrives, so that thinking produced meanwhile stays valid.